**Q: What style rules does the report-builder skill set for its chat summary?**

There are four, and every reporting skill in Anthropic's Small Business plugin shares them.

1. Numbers lead and words follow. The skill's example replaces "sales were strong" with "USD 43,200, up 8% versus last year."
2. Every number carries its comparison, because the skill counts a figure with no baseline as a missed insight.
3. The outlier gets named. "Portland is down 22%, the only location below last year" is preferred over "results were mixed."
4. The summary holds three findings at most.

Anything beyond those three findings goes in the XLSX workbook that report-builder delivers after the summary.